A marketing analyst tested her CSV analysis skill with nine prompts, all passing. Looking again, she noticed that they were nearly the same tidy sentence, while her coworkers write in fragments, ramble and misspell things.

In Agent Skills testing, should-trigger queries are prompts for which the skill ought to load, and they check whether the `description` captures the skill's scope. They should differ along four axes. Phrasing ranges across formal, casual, and typed with typos or abbreviations. Explicitness runs from naming the domain ("analyze this CSV") to describing only the need ("my boss wants a chart from this data file"). Detail mixes terse prompts such as "analyze my sales CSV and make a chart" with longer ones containing file paths, column names and backstory. Complexity changes the number of steps and decision points. The analyst should rewrite her nine prompts to spread across all four.